**Flashcards: MCP servers on self-hosted Claude Managed Agents**

Cover the back of each card and recall it. MCP stands for Model Context Protocol.

**Front:** How does a team obtain self-hosted Claude Managed Agents?
**Back:** It asks its Anthropic account team. A member of a Claude Console organization that already has access signs in to the Claude Console and switches to that organization.

**Front:** Why is no MCP tunnel needed for internal tools?
**Back:** The self-hosted server connects to MCP servers from inside your network, and only to hosts on your allowlist. MCP servers give agents tools in other systems such as an issue tracker, for reading or updating a team service's data or for using network-only tools.

**Front:** The host is allowed and the change applied. What puts the MCP server's URL on the agent?
**Back:** The MCP connector. The URL must be HTTPS unless the host is a loopback address.

**Front:** When is a private MCP server allowed by IP address?
**Back:** When it lies outside `10.0.0.0/8`, `172.16.0.0/12`, and `192.168.0.0/16`, or its DNS records aren't yours. Add the address to `mcp.allowed_hostnames`, apply the change, and use the address in the agent's URL.

**Front:** Which two cautions come with an IP address entry?
**Back:** The MCP server's certificate has to include the address. Other allowed MCP servers can redirect requests to it, so list it only if you trust them.

**Front:** On Kubernetes, `server.trustedCA.configMapName` is unset in the server values file. How do you supply a private certificate authority's `ca.pem`?
**Back:** Set the value to `cma-trusted-ca` and run:

```bash
kubectl -n cma-server create configmap cma-trusted-ca --from-file=ca.pem
```